**Q: Steps to get fakechat running in Claude Code? Do I launch its web server separately?**

No separate launch is needed. Fakechat is the demo channel for Claude Code (channels, in research preview, push messages into a running session), and its server starts automatically once the channel is enabled. With Bun installed, run `claude` and enter this at the Claude Code prompt:

```text
/plugin install fakechat@claude-plugins-official
```

Pick **Install for you (user scope)** to have it in all projects, and wait for `Plugin is now active.` Then exit Claude Code and restart it from your shell:

```bash
claude --channels plugin:fakechat@claude-plugins-official
```

Open `http://localhost:8787` in a browser to reach the chat UI and type a message. Team, Enterprise, and managed Console organizations need an admin to enable channels first.